**What stays the same when a Claude Messages API request changes cloud platform**

One JSON payload serves the sample curl calls on Amazon Bedrock, Claude Platform on AWS and Google Cloud (Anthropic managed), with a single difference. Each call sends `messages`, a `system` array of text blocks, `tools` whose entry has `name` and `input_schema`, and these settings:

```json
"max_tokens": 1024,
"stream": false,
"thinking": {"type": "adaptive"}
```

Outside the payload, every command includes the curl option `--max-time 600`. The field that varies is `model`: its value is `claude-opus-5-5` on Claude Platform on AWS and Google Cloud (Anthropic managed), and `anthropic.claude-opus-5-5` on Amazon Bedrock.